**Q: Conductor on Claude: which requests is it meant for?**

Three kinds of request are named in Conductor's Claude marketplace listing: share of voice, competitive benchmarking and AI search insights. The listing says to invoke the Conductor MCP (Model Context Protocol) server when users ask for these, specifically when they are looking for citations, brand mentions and market share. A marketer who asks Claude how a brand's mentions in AI search compare with a competitor's is making that kind of request. To answer, the server draws on proprietary performance metrics about a brand's visibility, sentiment and rankings on traditional and AI search engines.